# GKE, Amazon EKS and AKS side by side for self-hosted Claude Managed Agents

The Helm charts for self-hosted Claude Managed Agents give each session a sandbox pod, where a worker runs the agent's shell and file tools. Every cluster needs an Agent Sandbox controller and isolated nodes, but each cloud supplies them differently.

| | GKE | Amazon EKS | AKS |
| --- | --- | --- | --- |
| Controller | Agent Sandbox add-on | Upstream controller with its extensions | Upstream controller with its extensions |
| Sandbox nodes | GKE Sandbox node pool | Node group with gVisor's `runsc` | Node pool with Pod Sandboxing |

**GKE.** A new install of the latest release is best done on 1.36.3-gke.1767000 or later. Enable the add-on with `gcloud beta container clusters update <cluster> --enable-agent-sandbox`. If it was enabled already, check whether a migration is due, even with zero sandboxes. On an earlier version, hold automatic upgrades, install, and migrate the sandboxes before the hold expires.

**Amazon EKS.** Set `platform` to `eks` in `cma-values.yaml`. Register `runsc` as a containerd handler named `runsc`, and the chart registers the `gvisor` RuntimeClass against it.

**AKS.** Set `platform` to `aks`, and name the network policy engine in `aks.networkPolicy`: `cilium`, `calico` or `azure`. The `closed` and `gateway` egress modes require `cilium`, LocalDNS (a per-node DNS proxy) turned off, and further setup from the release archive's documentation. Any other engine stays on `egress.mode: publicInternet`. Test the chart on the cluster before agents do real work there.

EKS and AKS sandbox nodes share one label, `cma.anthropic.com/sandbox-node=true`, and one taint, `cma.anthropic.com/sandbox-node=true:NoSchedule`. Any other cluster uses `platform: generic`. The `eks`, `aks` and `generic` platforms all need a network plugin that enforces NetworkPolicy, as GKE does.

The archive's `kubernetes/chart/examples/` folder holds a complete values file per kind of cluster. The EKS example deletes a session's files after 7 idle days.